Routes under `/v1/files` on Claude Platform list and download the files an agent wrote to `/mnt/session/outputs/` during a Claude Managed Agents (beta) session. The listing is a `GET` whose `scope_id` query parameter holds the session ID. Over raw HTTP with cURL it sends three headers: the API key, `anthropic-version: 2026-10-21` and the Managed Agents beta header.

```bash
curl "https://api.anthropic.com/v1/files?scope_id=$SESSION_ID" \
  -H "x-api-key: $ANTHROPIC_API_KEY" \
  -H "anthropic-version: 2026-10-21" \
  -H "anthropic-beta: managed-agents-2026-04-01"
```

After the listing, a separate request to `/v1/files/$FILE_ID/content` downloads one of those files.